`promptSuggestions` slows down for inactive users since version 0.3.349 of the Claude Agent SDK for TypeScript. That release changed it to send fewer suggestions after 8 turns in a row with no action by the user. An app that wants a suggestion after each turn sets this variable:

```bash
CLAUDE_CODE_ENABLE_PROMPT_SUGGESTION=true
```